Most of the code merged in Anthropic's own engineering is written by Claude, by Anthropic's account. That engineering work was one of two settings, alongside Anthropic's products, in which speakers John Lopus and Liam Plambeck were to show the company's agent security in practice. The claim appears on the page for the webinar "How Anthropic secures its agents."